An infrastructure engineer writes a small script that reads a token from her shell environment and prints it as an `Authorization` header. She has heard that Claude Code hides such variables from some scripts and wants to know whether her personal MCP server, added to her user configuration, is affected.

Her script is a `headersHelper`, the command Claude Code runs to generate headers when connecting to an MCP server. Claude Code removes credential variables only for helpers that a repository or plugin supplies. It doesn't remove them for a server at user or local scope, in managed MCP, from a claude.ai connector, or supplied by the SDK or `--mcp-config`. It also keeps them for a server declared inline in an agent file from `~/.claude/agents/`, from managed settings, or passed with `--agents`.

Her server is at user scope, so the script can read its token from the environment as written.